**Old wording or new wording?**

Rafael rewrote the instructions of his accessibility-audit skill for Claude Code, cutting the `SKILL.md` file down and reordering the steps. He likes the new draft, but he also knows he is inclined to prefer whatever he wrote last. The change is sitting uncommitted while he hesitates.

The skill-creator plugin for Claude Code has a version comparison for this moment. It runs a blind A/B comparison between two versions of the skill, so Rafael can confirm the edit is an improvement before committing it.

This answers a different question from the plugin's benchmark. The benchmark compares runs with the skill against runs without it, while the version comparison sets one version of the skill against another.

In a terminal, he installs the plugin at the Claude Code prompt and then asks Claude to use skill-creator on the skill:

```text
/plugin install skill-creator@claude-plugins-official
```